**Q: Say a claude-for-manufacturing skill has both the consolidated dataset and a raw export open. Which one does it believe?**

That depends on what is being asked. On identity, meaning which part, which work order, which lot or which asset, the consolidated dataset wins. Its keys are normalized and its mismatches are classified, whereas a raw export's key is unnormalized by definition, so preferring the export silently reintroduces the drift that the `data-consolidate` skill just resolved. On the measured value, such as a sensor reading or an inspection measurement, the raw export wins, because it holds the value as recorded and that is why the skill went there. The plugin's contract says this rule matters operationally because reading two sources is how one report ends up carrying two different numbers for the same thing.